**Code review: `AnthropicVertex` in an Anthropic-managed project**

*Reviewing a Python pull request titled "add Anthropic-managed Google Cloud support". It instantiates `AnthropicVertex`. Approve?*

Request changes. `AnthropicVertex` is the client for Claude on Vertex AI, now called Claude Models on Google Cloud (Google managed). That Google-operated product has its own endpoints, request format and feature set, so the pull request targets the wrong offering.

Claude Models on Google Cloud (Anthropic managed) has a different client, currently in beta. In Python and TypeScript it is named `AnthropicGoogleCloud`. The Python version of the fix:

```python
from anthropic import AnthropicGoogleCloud

client = AnthropicGoogleCloud()
```

A useful habit for later reviews: a client name containing `Vertex` points to the Google-managed product, and a name containing `GoogleCloud` points to the Anthropic-managed one.